**How to invite someone into a group when you know only the group's name**

An invite to a Claude Enterprise organization accepts group IDs, which begin with `rbac_group_`. A manager's request usually names a group, such as "Engineering", so the ID has to be looked up first. This recipe uses the Admin API through the Anthropic Python SDK.

1. **Prepare the key.** The Enterprise Admin API key needs `read:rbac_groups` for the lookup and `write:members` for the invite. It also needs `write:rbac_groups`, which is required whenever `rbac_group_ids` is non-empty and, separately, whenever `role` is `managed`. Group assignment carries the extra scope because a group can grant the permissions attached to its roles.

2. **Find the ID.** `GET /v1/organizations/rbac_groups` lists the enterprise's groups with `id`, `name`, `source_type`, `role_ids`, `created_at` and `updated_at`. Groups managed by the identity provider (`scim`) are in the list too. The code below matches only a `direct` group, one that the enterprise created itself.

3. **Create the invite.**

```python
import anthropic

client = anthropic.Anthropic()

group_ids = [
    group.id
    for group in client.beta.organization.rbac_groups.list(limit=20)
    if group.name == "Engineering" and group.source_type == "direct"
]
if not group_ids:
    raise SystemExit("no matching group")

invite = client.organization.invites.create(
    email="newhire@example.com",
    role="managed",
    rbac_group_ids=group_ids,
)
print(invite.id, invite.status, invite.expires_at)
```

The two calls use different paths on the client. Groups are under `client.beta.organization.rbac_groups`, while the invite methods `create`, `list`, `retrieve` and `delete` are under `client.organization.invites`.

4. **Expect a delay in membership.** The person is placed in the group on accepting the invite, not when it is sent.

Organizations whose identity provider provisions users automatically (JIT or SCIM) cannot create invites through the API, so step 3 is unavailable to them.